Two success messages scroll past in a terminal at a bakery franchise, and then the script stops. The engineer linking claude.ai to an ingredient-inventory MCP server wonders whether two is close enough.

It isn't. Before a Claude Enterprise MCP tunnel release is installed or upgraded, this loop checks the signature and provenance of the chart and both images, using cosign 3 or later in bash or zsh, with digests from the MCP tunnel releases page:

```bash
(
  set -- \
    --certificate-identity-regexp '^https://github\.com/anthropics/(mcp-gateway|tunnel)/\.github/workflows/publish\.yml@refs/heads/main$' \
    --certificate-oidc-issuer https://token.actions.githubusercontent.com
  for REF in \
    us-docker.pkg.dev/anthropic-public-registry/charts/tunnel@<chart-digest> \
    us-docker.pkg.dev/anthropic-public-registry/images/tunnel-gateway@<gateway-digest> \
    us-docker.pkg.dev/anthropic-public-registry/images/tunnel-client@<client-digest>
  do
    cosign verify "$@" "$REF" > /dev/null &&
      cosign verify-attestation --type slsaprovenance1 "$@" "$REF" > /dev/null &&
      echo "Verified $REF" || exit 1
  done
)
```

Each artifact that passes both commands prints one `Verified` line, and the first failure ends the loop. Three lines mean the engineer can deploy by those digests. With fewer than three, the release must not be deployed, and the "Verification fails" guidance gives the fix.